# How to govern connectors as an Owner on Claude Team or Enterprise

Connectors link Claude to systems such as Google Drive, Gmail, Microsoft 365, Slack, or a CRM through a custom connector. Claude reads from a connected system when that is relevant to what a staff member asks, and it takes actions there if the organization allows them. Owners make these decisions.

1. **Choose which connectors are available at all.** Making one available doesn't hand Claude anyone's login. Each person signs in to the connected tool with their own account, and Claude sees only what that person has access to.

2. **Set a permission for each action.** Every action of a connector can be set to always allow, needs approval or blocked. An Owner might always allow one action and require approval for another on the same connector.

3. **On Enterprise, assign connectors to groups.** Deciding which groups get which connectors is available on Enterprise only.

4. **Check for the two exceptions to per-person access.** Both are set up on purpose. A custom connector, one built by an IT team or a vendor, that uses a single shared login reaches whatever that login can access. With enterprise-managed authorization, IT authorizes a connector once for everyone.

5. **Deal with desktop extensions.** In the Claude Desktop app, desktop extensions are open by default. They stay open until the organization turns on the allowlist, so an Owner who wants them restricted has to enable it.

Someone who holds only the Admin role can invite and remove people but can't change these organization settings, and needs to pair up with an Owner.